**I'm new to running a support team, and a coworker pointed me to the Pylon integration for Claude. What is it actually supposed to help me with day to day?**

Pylon's listing in the Claude Marketplace states the purpose this way: "Stay on top of your support queue while connecting Claude's insights to real customer conversations." That sentence makes two claims. The first is about keeping up with the queue of customer issues held in Pylon, a customer support platform. The second is about linking Claude's insights to actual conversations with customers. The tool list includes `search_issues` and `get_issue_messages`, whose names point to searching issues and retrieving an issue's messages. The description comes from the listing itself.